**Q: I'm new to Claude Tag. Our team wants Claude to follow a few rules in our Slack channel and to reply without being tagged each time. Do we have to go through an admin?**

Often you don't. Every Claude reply in a channel ends with a footer, and its Configure link opens a claude.ai page for that one channel. There you set the channel's instructions and whether Claude replies without an @-mention. Sending `@Claude !configure` in the channel gets you a link to the same page.

Channel members can change these settings unless an admin has restricted editing, and editing the Channel instructions field requires membership in your Claude organization. Channel managers can change them for their assigned channels. Replies in DMs have no Configure link.